Ingrid is adding a feature to Anthropic's Rust SDK that closely resembles two existing ones. She is tempted to copy a shared function into her own folder and to store some results for speed.

The design rules in the anthropic-sdk-rust `CLAUDE.md` start by asking how the repository already does it. A new sibling follows the shape of the existing ones, and a shared helper is extended rather than copied into a feature's folder. A helper with one caller is inlined. When a helper is extracted, every existing caller moves to it in the same PR.

Her cache is allowed only for a cost she has measured, with the number given in the PR. She should also name things for what they mean, not how they are built, and order each file by importance: what a reader came for at the top, small internal helpers at the bottom.